A finance dashboard that shows Claude API spend in dollars needs one unit conversion when it pulls from Anthropic's Usage and Cost Analytics API. If the rows for a week add up to 91500, the organization spent $915.00, because the figures are counted in cents. The conversion applies whether the read is grouped by model, by cost type or by token type. The values in question are the `amount` figures that `GET /v1/organizations/analytics/cost` returns.